**Q: My Claude Code cloud sessions need a few env vars, some setup steps, and the right network access. Where does that kind of configuration live?**

It belongs in a cloud environment. In Claude Code, cloud environments configure three things for cloud sessions: network access, environment variables, and setup scripts. Each item on your list maps to one of those.

Cloud scheduled tasks (formerly routines, in research preview) use environments too. On a task's detail page, open the menu next to its name, select **Edit**, and find the cloud environment selector. If the selector reads **Unavailable environment**, that environment was archived or is no longer available to your account, so choose another one and save your changes.